An online chess club lets members attach a Claude account. In testing, a member starts the process, logs out in another tab, and then approves, and the callback handler has no rule for that case.

When linking Sign in with Claude (beta) to a logged-in account, the server has already stored the account's ID with `state`, `nonce`, and the code verifier. Before exchanging the code, it checks that this account is still the one logged in to the browser's session. If it isn't, or no one is logged in, it redirects to an error page and leaves the code unexchanged.

After validating the ID token, the handler skips the email lookup and stores the token's `sub` on that account. If another account already has that `sub`, it shows an error instead. After linking or showing an error, it deletes all four stored values so that nobody can reuse them.